Wanting the same security reviewer and test runner on every project, Marcus committed a `.claude/teams/teams.json` file to his repository. Claude Code ignored it as configuration.

Agent teams, the experimental Claude Code feature enabled with `CLAUDE_CODE_EXPERIMENTAL_AGENT_TEAMS=1`, have no project-level team config, so Claude treats that file as an ordinary one. The real config lives at `~/.claude/teams/{team-name}/config.json`. Claude Code generates it at session startup and keeps runtime state in it, such as session IDs and tmux pane IDs, so Marcus shouldn't create or edit it either.

Reusable teammate roles belong in subagent definitions, which describe a role once. Marcus defines a security-reviewer subagent type and names it when asking the lead session for a teammate:

```text
Spawn a teammate using the security-reviewer agent type to audit the auth module.
```